Lambdas and error propagation both suffer from the function coloring problem under one Java language feature, which also produces verbose handling code and pushes error handling to abstraction levels that cannot do anything about the failure. That feature is checked exceptions. Kotlin left them out because they are widely seen as a mistake in Java, and the Anthropic Java SDK for the Claude API does not use them either.